Storage, reads, writes, key operations, and any network transfer are billed as usual by the cloud provider of whichever party owns the storage, be it a company building on Claude or that company's customer. The storage can be Amazon S3 or Google Cloud Storage, held in the owner's own account. These terms apply to either storage option in Anthropic's Enterprise Frontier Safeguards zero data retention, or EFS ZDR.